**How to Manage the Members of an RBAC Group**

These steps use the Claude platform's organization API to inspect and change who belongs to an RBAC Group, a group of Users in a Claude Enterprise tenant. In each path, `{rbac_group_id}` stands for the group's ID.

1. See who is in the group. This request lists its members:

```
GET /v1/organizations/rbac_groups/{rbac_group_id}/members
```

2. Add a User by sending `POST` to the same path:

```
POST /v1/organizations/rbac_groups/{rbac_group_id}/members
```

3. Remove a User with `DELETE`, placing that User's ID at the end of the path:

```
DELETE /v1/organizations/rbac_groups/{rbac_group_id}/members/{user_id}
```

Two restrictions can block steps 2 and 3.

The first concerns where the group came from. If an identity provider provisioned it, its source type is `"scim"`, and its membership cannot be modified via the API. That rules out both adding and removing Users.

The second concerns owner access. When a role attached to an RBAC Group in the request grants owner access, the API answers with HTTP status 400 and the error code `rbac_group_grants_owner_access`. The accompanying details object is `RBACGroupGrantsOwnerAccessErrorDetails`. For such a group the API does not add members, either directly or through an invite, and it does not remove members. It will not delete the group either. Make the change in the organization's admin settings in Claude instead.